**Gateway login works on my colleague's laptop but fails in my WSL2 shell. Why?**

*Our Claude apps gateway sits in a public block that IT listed in `gatewayInternalNetworks`. Same managed settings, different result.*

For a gateway inside a listed block, Claude Code v2.1.268 or later requires your machine to connect from an address inside that same block. `/login` refuses a machine behind NAT, inside a container or WSL2, or on a VPN whose address pool sits outside the block. The refusal names the address you connected from, so compare it with the declared block.

Check your proxy variables too, because the connection must be direct. If `HTTPS_PROXY` applies to the gateway host, `/login` refuses and names the `NO_PROXY` entry to add.